**`"enabled_events": []` is not an off switch**

`enabled_events` names the event types that an organization webhook endpoint (Claude API, beta) receives, but emptying it in an update clears nothing. After a request with the body below, the endpoint still has its earlier event types and deliveries continue:

```json
{"enabled_events": []}
```

Two requests do stop deliveries: an update that sends `"state": "disabled"`, and `DELETE /v1/organizations/webhooks/{webhook_endpoint_id}`, which deletes the endpoint.